**Gateway wants `x-api-key`. Need the minimal workflow step for claude-code-action.**

Two environment variables cover it. Claude Code sends a credential stored in `ANTHROPIC_API_KEY` in the `x-api-key` header, so a Claude Code GitHub Actions step for this kind of LLM gateway (an organization-run proxy to the model provider) sets the base URL and the gateway key:

```yaml
steps:
  - uses: anthropics/claude-code-action@v1
    env:
      ANTHROPIC_BASE_URL: https://llm-gateway.example.com
      ANTHROPIC_API_KEY: ${{ secrets.GATEWAY_API_KEY }}
```

Swap in your gateway's address; the example reads the key from a secret named `GATEWAY_API_KEY`. Make sure the step has no `anthropic_api_key` input, because that input overrides the variable, and drop the `with` key if no inputs remain.